A recent graduate outside the United States wants to start her first company, possibly one with a social mission, and she is looking for programs that help young founders build with AI. Two partnerships that Anthropic announced with the fall release of Claude for Small Business are relevant to her. Anthropic said it is a founding partner of IncuVersity, a new program from The DO that aims to help 20,000 early-career entrepreneurs build businesses with Claude over the coming years. That figure is the program's goal. Anthropic also said it is partnering with Echoing Green, which backs early-stage social entrepreneurs around the world, as Echoing Green incorporates Claude into its new AI-focused programming. The first matches her career stage, and the second matches the social mission she is considering.